# How to remove a telemetry destination with curl

These steps delete a telemetry destination, a target that receives spans from the Claude API, by calling Anthropic's API host directly with curl. The operation belongs to the beta organization endpoints.

**1. Find the ID.** The only path parameter is `destination_id`, a string. Telemetry destination IDs look like `tdst_...`. Store the one you want to remove in a shell variable named `DESTINATION_ID`, and keep your API key in `ANTHROPIC_API_KEY`.

**2. Send the request.** Use the `DELETE` method and pass the key as a bearer token:

```bash
curl https://api.anthropic.com/v1/organizations/telemetry_destinations/$DESTINATION_ID \
    -X DELETE \
    -H 'anthropic-version: 2026-10-21' \
    -H "Authorization: Bearer $ANTHROPIC_API_KEY"
```

**3. Know which headers are optional.** The endpoint accepts `anthropic-version`, which is a string, and `anthropic-beta`, which is an array of AnthropicBeta values. Neither is required. The command above sets `anthropic-version` to `2026-10-21` and leaves `anthropic-beta` out.

**4. Read the confirmation.** Success comes back as a 200 response whose body is a `BetaDeletedTelemetryDestination` object with two fields:

```json
{
  "telemetry_destination_id": "telemetry_destination_id",
  "type": "telemetry_destination_deleted"
}
```

The value shown for `telemetry_destination_id` is a placeholder; a real response holds the `tdst_...` ID of the destination that was removed. The `type` field is `"telemetry_destination_deleted"`. Note that the request names the ID `destination_id`, whereas the response names it `telemetry_destination_id`. Comparing the returned value with the one you sent confirms which destination is gone. Check the ID before step 2, because a deleted destination can't be restored.